No archive or bundle download exists for Agent Skills in the Model Context Protocol Skills Extension that SEP-2640 (Final status, created 2026-04-23) describes. Every file is its own resource: a reference document such as `skill://pdf-processing/references/FORMS.md` has an address under the same skill path as the main instructions file. The address of that main file, `SKILL.md`, can be passed to `resources/read`, and it is the value held in the skill entry's `uri` field.